In the Claude API Go SDK, `client.Files` gives access to the Files API, the Claude Platform feature for uploading files that message requests later reference by ID. The Files API is out of beta, so calls through `client.Files` carry no beta header. One condition applies: the SDK has to be version 1.65.0 or later.

```go
// f is an open file; no beta header is attached
meta, err := client.Files.Upload(ctx, anthropic.FileUploadParams{
    File: anthropic.File(f, "upload_me.txt", "text/plain"),
})
```